For an internal wiki, an engineer at a podcast hosting company keeps a table of every capability that the team's episode-search bot uses. Each row has columns for status, platforms and data retention eligibility. The newest row covers the bot reasoning between its lookups, and she was about to type a bare "yes" in the last column.

The accurate entry has two parts. On Claude Platform, thinking across tool calls, as shown in Anthropic's tutorial "Build an agent that thinks across tool calls", is eligible for zero data retention (ZDR). However, restrictions apply to Covered Models. A plain "yes" would lose that exception, so the cell should read "ZDR eligible; restrictions apply to Covered Models." Before anyone relies on the row, the team should check whether its model is a Covered Model and what the restrictions are. The status column can say stable.